Priya, a platform engineer, keeps her company's Anthropic organization in Terraform and needs her configuration to read the details of one existing access group. She knows the group's identifier and wants to learn what else she has to supply.

Nothing else is required. The Anthropic Terraform provider, which is in public beta and may still have breaking changes, includes the `anthropic_rbac_group` data source. A data source is a Terraform block that reads information, and RBAC stands for role-based access control. This data source takes one required argument, `rbac_group_id`, a String holding the ID of the RBAC Group to read.

Priya's configuration points at the provider's only official source address:

```hcl
source = "anthropics/anthropic"
```

She runs `terraform init` to install the provider from the Terraform Registry, then sets `rbac_group_id` on the data source to the group's ID.